**On my Mac, npm-installed Claude Code once refused every background session for a stretch while it updated itself. Was that a known behavior?**

Yes, on versions before v2.1.257. While an npm self-update was installing on macOS, each start of the background service, the process that hosts background sessions, failed for the length of the install window. The reason quoted in the `background service exited before it became reachable` error was `Error: claude native binary not installed.`

That line appears because the install was replacing the Claude Code binary, leaving the service to run npm's placeholder. Retrying after the install finishes is the remedy, and if the line persists with nothing installing, complete the npm install.